Unaccepted Platform Zero Data Retention terms, a credential from an organization other than the one serving your end customers, or access that needs a few more minutes: consider these when the Claude API won't return the newest version of Anthropic's zero data retention (ZDR) eligibility list (beta `platform-efs-attestation-2026-11-05`). Take it to your account team if the failure persists or if `data` comes back with no entries. One group should anticipate the failure: platforms whose end customers apply to Anthropic directly aren't given the list. The status code in question is 404.